Priya teaches piano from a studio above a bakery. She has plenty to say about her lessons but cannot decide what goes at the top of the page and what goes at the bottom.

The content rewrite guide in the seo-ai-visibility skill, from Anthropic's small-business plugin, lays out a four-part order:

1. Answer the question in the first two sentences, whatever the page is about.
2. Give the specifics: prices, timelines, what is included, what is not, and where the business works.
3. Give the context: why it matters, how the work is done, and what to expect.
4. End with one clear next step, such as call, book or ask.

For Priya, that means what she teaches comes first, then fees and lesson length, then her teaching approach, then a single invitation to book.